Rafael runs platform engineering at a retail company. A colleague, who is moving to another job next month, offered the token from her own Claude subscription as the credential that all the team's repositories would share when Claude responds on GitHub.

For the Claude Code GitHub Action, which runs Claude Code in GitHub workflows, that offer should be declined. An OAuth token, the kind stored as `CLAUDE_CODE_OAUTH_TOKEN`, is tied to the subscription of the person who ran `claude setup-token`, so avoid it for a secret shared across repositories.

The right shared credential is a Claude Console API key that keeps working after its creator leaves. One example is a service account key scoped to a single Console workspace. Rafael creates such a key and stores it as the organization-level Actions secret `ANTHROPIC_API_KEY`, where it doesn't depend on any one employee's subscription.